Requests arriving at your remote Model Context Protocol (MCP) server from Claude originate on Anthropic's servers, never on your machine's network interface. That can be unexpected for people using Claude Desktop or Cowork, since both programs run on the user's own computer. The reason is that the Claude account configures and brokers remote connectors. This cloud-originated connection is how custom connectors behave on all Claude clients, with claude.ai and the mobile apps working the same way.